A law student on Claude Free took part in one of Anthropic's research interviews in April 2026. He has read a short overview of what gets collected, but he likes to go to the fuller text and does not know which document to look for.

His session ran on Anthropic Interviewer, the research survey tool available on Claude Free, Pro and Max. The document he wants is the Supplemental Anthropic Interviewer Privacy Policy, which explains more about how Anthropic handles Study Participation Data. That term is Anthropic's collective name for what it collects in sessions completed on or after March 23, 2026: interview responses, any associated survey or study metadata, associated account data, and participation metadata such as timestamps and session identifiers. Reading that supplemental policy gives him further detail on how this data is handled.